**Q: A teammate told me inline agents get saved once they're defined, so they're basically the same as predefined agents. Is that how Managed Agents treats them?**

That belief is mistaken. In the Managed Agents multiagent configuration exposed by the Anthropic Terraform provider's `anthropic_beta_agent` data source, inline agents are not saved. An agent defines them when it spawns session threads, or a workflow run's plan defines them. Predefined agents are saved agents, and each one is resolved to a specific version.

The schema under `multiagent.multiagent_20261001` reflects this difference. Both `subagents.enabled` and `workflows.enabled` have an `inline_agents` attribute that only says whether inline agents can be defined, using `disabled` and `enabled` blocks with no attributes. Both also have a `predefined_agents` list, whose entries identify each saved agent by `id` (String) and `version` (Number).